**Q: I was planning to key a map on `display_name` from the `anthropic_skills` results, since every skill has its own name. That's safe, isn't it?**

It is not safe, because `display_name` is not unique, so two skills can carry the same one. In the `items` returned by the Anthropic Terraform provider's `anthropic_skills` data source, `display_name` is a human-readable, single-line label for the Skill, with a maximum of 255 characters.

You are right that every skill has one. The attribute is always set: when it is omitted at creation, it is derived from the `name` field in the SKILL.md frontmatter. Being always present does not make it distinct, though. The attribute that uniquely identifies a skill in `items` is `id`, which makes it the better key for a map.